The text editor tool, Claude Platform's tool for viewing, creating and editing text files, is supported by thirteen models across the Opus, Sonnet and Haiku families:

- Opus: claude-opus-5-6, claude-opus-5-5, claude-opus-5, claude-opus-4-8, claude-opus-4-7, claude-opus-4-6 and claude-opus-4-5-20251101
- Sonnet: claude-sonnet-5-6, claude-sonnet-5-5, claude-sonnet-5 and claude-sonnet-4-6
- Haiku: claude-haiku-5-5 and claude-haiku-4-5-20251001

Two of these identifiers, one Opus and one Haiku, end in a date suffix that is part of the model name.